**I'm already running Claude Code inside tmux, so agent team teammates should open in panes automatically, right? Mine all stay in the main terminal.**

Being inside tmux isn't enough. In the experimental agent teams feature, teammates run in-process, meaning inside your main terminal, until you change the `teammateMode` setting. Put this in `~/.claude/settings.json`:

```json
{
  "teammateMode": "auto"
}
```

The `"auto"` value makes the display depend on where you launch Claude Code. Inside tmux or iTerm2, teammates open in split panes, one pane each. In any other terminal, they run in-process. Panes in iTerm2 also need the `it2` CLI installed and iTerm2's Python API enabled. Once the setting is in place, run `claude` inside tmux or iTerm2 and ask Claude to spawn teammates.